**Why isn't a bare program name enough for `sshHostCommands` on Windows?**

*`"command": "acme-dev create"` is fine on my Mac. I assumed Windows finds it on the PATH too.*

That assumption holds only on macOS and Linux. An `sshHostCommands` entry lets users create a remote machine from Claude Desktop, and on those two platforms its program can be either a name on the `PATH` exported by the user's login shell or an absolute path. Windows requires the absolute path of an `.exe`, `.cmd`, or `.bat` file, beginning at the drive letter. Because the setting is JSON, double every backslash or use `/`:

```json
"command": "C:\\Tools\\acme-dev.exe create"
```

```json
"command": "C:/Tools/acme-dev.exe create"
```